A build engineer's nightly script passes an agent's reply straight to a JSON parser, and one stray Markdown wrapper would end the job with nothing saved to inspect. The Claude Cookbook vulnerability detection agent (Claude Agent SDK, Python, April 22, 2026) parses its report step's reply defensively, even though its prompt already forbids code fences:

````python
raw = report_json.strip()
if raw.startswith("```"):
    raw = raw.split("\n", 1)[1].rsplit("```", 1)[0]
try:
    report = json.loads(raw)
except json.JSONDecodeError as e:
    print(f"[report agent did not return clean JSON: {e}]\n")
    print(raw)
else:
    print(json.dumps(report, indent=2))
````

Here `report_json` is the text returned by the report `query()` call. The code strips whitespace, then drops the opening fence line and the closing fence if the reply starts with one. When parsing fails, it prints the error and the raw output. This checks only that the text parses; production code should also validate with `jsonschema` and retry on failure.